**Included files must be merged**

A file that the root `REVIEW.md` includes with an `@` line has to be merged into the branch that Code Review reads `REVIEW.md` from. Code Review, part of Claude Code, reads `REVIEW.md` and its included files from the same commit, and never from the pull request's own changes. That branch is the pull request's base branch or the default branch, and it must be protected for the include to be expanded.